**Enterprise Admin Console as a configuration channel**

The Enterprise Admin Console is the option to evaluate first for delivering configuration to Claude Desktop on 3P (a third-party provider). Admins don't run a server or push a profile for each change, and they get SSO, SCIM, policies for each group, and Claude in Chrome. The inference connection applies to the whole organization, and users hold an Anthropic account for sign-in. Devices need api.anthropic.com at every launch; if that host is unreachable, the app can't connect to the provider until it can be reached. Sign-in also needs claude.ai, hcaptcha.com, and *.hcaptcha.com.